A founder should end up with code whose structure they can explain, since code that merely runs falls short of the target set in Anthropic's Founder's Playbook, a guide to building an AI-native startup. Reaching that target means settling architecture and scope first, then treating every build session as the execution of existing product decisions, with no fresh ones thrown in. After those two things are defined, the main tool for generating, testing, debugging and iterating on the minimum viable product is Claude Code.